**Q: Claude Whiteboards needs a paid plan but works on my phone too, correct?**

Correct on both points. Anthropic's changelog of November 10, 2026 says that the Claude Whiteboards beta, a shared board for brainstorming with your team and Claude, is on all paid plans. It runs on three platforms: web, desktop, and mobile. Enterprise users have one extra condition, because the feature is off on Enterprise plans until an admin turns it on in Organization settings > Artifacts. On Team plans it is on by default.